A research preview MCP tunnel in claude.ai can be recognized from its page: it shows a **Beta** badge or **Beta token**, or it has no **Connect tokens** section. For this kind of tunnel, the Claude Enterprise procedure for correcting a wrong tunnel domain or ID applies only on release 3.0.0 or later. An install on an earlier release should follow the upgrade from research preview, or its administrators should contact their Anthropic account team.